An esports league wrote its own gatekeeper that decides what staff and volunteers may do on the agent server. Separately, its bracket service believes whichever team name arrives with an agent's call. Dozens of volunteers can build agents.

Upgrading to self-hosted Claude Managed Agents 0.20.0 requires two reviews here. The gatekeeper counts as your own authorization service, so update its rules and your settings. Otherwise, the server doesn't start, or the rules allow more than you intend.

The bracket service trusts session metadata passed in headers or agent tokens. In 0.20.0, someone with the `developer` role can set that metadata to pose as someone else, so a volunteer could appear to be a rival team's captain. Keep the `developer` role only for people whom you trust, and review the volunteer list before the upgrade.